A wedding planner recorded a video call with a couple and wants Claude to fetch it. He copies the number from the calendar invitation, passes it along, and is told that nothing can be found.

The tool involved is `get_recording_resource` on the Zoom MCP server, reached through the partner-built Zoom plugin for Claude. The plugin's troubleshooting guide warns against assuming that a scheduled meeting number is the same identifier the recording flow uses, and that assumption is what the planner made.

When `get_recording_resource` cannot find its target, the guide says to call `recordings_list` first and then use the identifier returned by that live listing. The planner should list his recordings, locate the call with the couple, and pass the listed identifier to `get_recording_resource` in place of the number on the invitation.